Claude Code has just finished one piece of an inventory feature, and the warehouse software maintainer directing it wants to send the next request right away. Anthropic's agentic coding guide recommends validating at each checkpoint first. After every implementation step, she should run the tests and review the code changes. Claude Code can take part in this, since it can help analyze test results and identify issues. The guide adds a condition for the user to enforce: don't let it move forward until the current functionality is solid. If a test fails, the next piece waits. These checkpoints belong to test-driven development, the tests-first method that the guide recommends because it gives an agentic coding tool guardrails and clear success criteria.